**Explaining why in flexible skill instructions**

Explaining why is a technique for the flexible parts of an Agent Skill, meaning the parts where multiple approaches are valid and the task tolerates variation. There, stating the purpose of an instruction can be more effective than issuing a rigid directive. The reason is that an agent that understands the purpose behind an instruction makes better context-dependent decisions. Fragile operations are a different case, and they call for prescriptive wording.